The chronology skill of the litigation-legal plugin (Anthropic's anthropics/claude-for-legal repository) tells Claude to ask a question before working with a set of litigation documents: "Were any of these documents obtained through disclosure or discovery in legal proceedings?" If so, Claude is to confirm one of three things: the use falls within the proceedings in which the documents were disclosed, the user has permission or consent, or the documents are now public. Without that confirmation, the skill raises the flag "⚠️ Disclosed documents may have use restrictions. Confirm this use is permitted before proceeding."